**Covered Models and data retention**

Covered Models are a category of Anthropic models that require 30-day data retention. They aren't available to a commercial organization that has zero data retention (ZDR) enabled. One exception exists: Anthropic can expressly authorize it for a particular organization, and only with that express authorization can Covered Models be used while ZDR is on.